A junior developer has been told to pad a raw Zoom meeting recording with silence, and she is unsure how many bytes a given stretch of silence should take up.

The arithmetic is worked out in the gap-filling audio recording example of the Zoom plugin's RTMS skill (anthropics/knowledge-work-plugins). Three constants describe the audio: 16000 samples per second, 2 bytes per sample because it is 16-bit, and 20 ms per frame. The function `generateSilentFrame(durationMs)` converts a duration into a sample count and returns a buffer of the matching size as silence.

```javascript
const SAMPLE_RATE = 16000;
const BYTES_PER_SAMPLE = 2; // 16-bit
const MS_PER_FRAME = 20;

function generateSilentFrame(durationMs) {
  const samples = SAMPLE_RATE * durationMs / 1000;
  return Buffer.alloc(samples * BYTES_PER_SAMPLE);
}
```

Calling it with `MS_PER_FRAME` gives 16000 × 20 / 1000 = 320 samples, and at 2 bytes each the buffer is 640 bytes long.